`org_connector_domain_guard_updated` is the Claude Compliance API activity type recorded when an Enterprise admin changes whether connectors are restricted to verified domains. A different type, `org_compliance_api_settings_updated`, is recorded when the organization's settings for the Compliance API itself are updated. Each name is a valid value of the `activity_types[]` query parameter on `GET /v1/compliance/activities`, which lists the tenant's activities.